**I'm adding a column to our request logs for the inference speed Claude used. Should I just record whatever we passed in?**

Record what the response reports. Fast mode on the Claude API is requested with `speed: "fast"` and delivers up to 2.5x higher output tokens per second. The response's `usage` object has its own `speed` field showing how the request actually ran, either `"fast"` or `"standard"`. In the Python SDK, that value is `response.usage.speed`:

```python
import anthropic

client = anthropic.Anthropic()

response = client.messages.create(
    model="claude-opus-5-5",
    max_tokens=1024,
    speed="fast",
    messages=[{"role": "user", "content": "Summarize this log entry"}],
)

print(response.usage.speed)  # "fast" or "standard"
```

In the raw JSON, `speed` sits inside `usage` alongside `input_tokens` and `output_tokens`.